Feedback synthesis can sprawl into a tag list forty rows long, which will not fit a one-page brief and pulls a roadmap discussion away from the strongest signals. In Claude Cowork, the fix is written into the prompt. Telling Claude how many groups to produce makes it genuinely cluster the feedback, which is why the Claude Academy example gives a number range of "5 to 7 themes."